Idle time, which Claude Desktop on third-party (3P) uses for automatic deletion of idle sessions, counts from the session's last activity, such as a message, or from when the app imported the session, whichever is later. In Claude Desktop 20.10192.0 or later, opening a chat or a task also counts as activity. Before 20.10192.0, opening one counts as activity only until the app quits. Pinned sessions aren't exempt from deletion.